Which customer does an Access Transparency record concern? For a platform serving Enterprise Frontier Safeguards (EFS) customers, three outcomes are possible. The record may have no identifying field at all, in which case it names no customer. It may have only a message ID, found in `resource_details.id`, which the platform resolves through its log of message IDs. Or it may point to the customer outright, through the field that the platform checks first: `user_profile_id`.